**Same $10 / $50 price for Claude Fable 5 and 5.1, so what do I actually gain from the later one?**

Claude Fable 5.1 adds four API features that Claude Fable 5 lacks:

- per-message `effort`
- turn-scoped `clear_at` system messages
- progress updates through `thinking.display: "updates"`
- content provenance

It is also stronger at long-running agentic coding, multistep research, vision, long-context retrieval, computer use, and knowledge work with documents, spreadsheets and slides. The input and output rates per million tokens are unchanged.

Three breaking changes come along: forced `tool_choice` returns a 400, thinking blocks are bound to the producing model, and editing earlier turns invalidates them. For new work, `claude-fable-5-2` is preferred over both.